`claudeAiImport`, `deploymentDisplayName`, and `deploymentDisplaySubtitle` gained two more delivery routes in Claude Desktop v1.25927.0 (2026-08-04), among that release's changes for third-party (3P) deployments. Each key began accepting values from MDM (device management) and from a local configuration file as well as from a bootstrap server. The two display keys customize the deployment name and an optional subtitle shown in the account menu and sidebar.